An online tutoring platform has packaged teaching guidance for hundreds of school subjects, one bundle per subject. Its design runs several agents in a single session, and the architect assumes each agent gets its own allowance of bundles.

In Claude Managed Agents these bundles are skills: reusable, filesystem-based resources that give an agent workflows, context, and best practices. The ceiling is 500 skills per session. Skills are counted once across all of the session's agents, so the limit is session-wide and adding agents does not raise it.

Suppose a science agent carries 300 skills and a humanities agent carries 250 entirely different ones. Together that is 550, which exceeds the maximum for one session. The architect should total the skills across every agent in a planned session and keep that number at 500 or below, for example by running the two subject areas in separate sessions.